**`admin` and every user's MCP tokens**

The `admin` role on a self-hosted Claude Managed Agents server can start a session that uses any user's vault. For that reason, grant it only to groups that you trust with every user's MCP tokens. In the `roles` list of the `auth.issuers` entry, map it to exact group names:

```yaml
roles:
  - group: cma-admins
    role: admin
```